**Worked example: choosing the memory store beta header in Python**

Suppose an application sets its beta headers explicitly and runs Claude Managed Agents on several platforms. Beta headers are how Claude Platform opens experimental features and new model capabilities to callers before those features join the standard API. Memory stores, which let an agent keep information between sessions, are such a beta feature, and the header they need depends on the platform.

A small lookup in plain Python captures the rule. The dictionary keys are the application's own labels, not API values.

```python
MEMORY_STORE_BETA = {
    "claude_api": "agent-memory-2026-07-22",
    "claude_platform_on_aws": "agent-memory-2026-07-22",
    "google_cloud_anthropic_managed": "agent-memory-2026-07-22",
    "amazon_bedrock": "managed-agents-2026-04-01",
}

def memory_store_beta(platform):
    return MEMORY_STORE_BETA[platform]
```

Three of the four entries match. The Claude API, Claude Platform on AWS, and Claude Models on Google Cloud (Anthropic managed) all require `agent-memory-2026-07-22`. The fourth differs: `memory_store_beta("amazon_bedrock")` yields `managed-agents-2026-04-01`, because Bedrock uses that value for memory store requests and `agent-memory-2026-07-22` should not be sent there.

The function returns one string, which callers use as a replacement and never append to the Managed Agents value. On the Claude API, a memory store call with both `managed-agents-2026-04-01` and `agent-memory-2026-07-22` fails with a 400 error, and the same holds on Claude Platform on AWS and on Claude Models on Google Cloud (Anthropic managed).

The helper applies only to memory store calls. Session endpoints use `managed-agents-2026-04-01`, and that includes the request that attaches a memory store to a session.